The revenue-by-product and revenue-by-geography charts, `task4_charts/chart_03_revenue_by_product.png` and `task4_charts/chart_04_revenue_by_geography.png`, are both marked mandatory in Phase C of Task 5 of Anthropic's initiating-coverage skill. Each is paired with a Word table drawn from the financial model's Revenue Model tab. The Revenue by Product table has 20-30 rows, with columns for product name, historical years, projected years, % of Total and YoY (year-over-year) Growth. The Revenue by Geography table has 15-20 rows showing each region with historical and projected years.